**Q: If a late-stage competitor's safety data can't be found quickly, can asset-comps just put "TBD" or "Not publicly available" in that spot?**

Not TBD, and the second phrase has to be earned. The asset-comps skill in Anthropic's anthropics/life-sciences repository forbids placeholder text such as TBD or Unknown for the efficacy and safety data of Level 1–2 (marketed and late-stage) competitors. It permits "Not publicly available" only after two steps: checking the canonical source, and running at least one search aimed at disproving the claim of absence. The anti-fabrication protocol and Absence_Claims in `00-research-standards.md` require both. Only then does the item count as researched rather than as a gap.